`callAgent` and `notify` are two existing members of `ListenerContext` in the UI State and Components Specification of the email-agent demo (anthropics/claude-agent-sdk-demos). A listener, the script that handles an event such as a received email, gets this context as an argument. `callAgent` accepts an `AgentOptions` object, calls an AI agent and resolves to a `StructuredOutput`. `notify` accepts a message string, issues a notification and returns `void` rather than a promise.

```typescript
interface ListenerContext {
  callAgent: (options: AgentOptions) => Promise<StructuredOutput>;
  notify: (message: string) => void;
  // ...other members
}
```